**Q: Claude gave me a draft of my builder brief and it looks pretty good. Am I done with the exercise?**

A few steps remain. In Claude Academy's "AI Fluency for builders" course, the draft from Claude or another AI assistant is followed by a review. Go through it together with the AI and add anything that is missing. Then request a format that is easy to copy and reuse.

The format matters because a builder brief is a reusable context document, meant to be pasted into future AI sessions at the start of a project. The reviewed and reformatted version becomes your builder brief for the course, and you will reference it in later exercises.